**Q: I'm worried the retro draft from Claude Cowork will just be a long inventory of tickets that nobody wants to talk through. How should I word the request?**

Two instructions address that. First, ask Claude Cowork for the reason behind each item, with wording like "slipped with reasons." A retro is about why things happened, and asking for the why forces synthesis instead of a list. Second, set a length limit:

```
Keep each section to what's discussable in a 30-minute meeting.
```

A length budget prevents the exhaustive list and surfaces what is worth talking about. Put both in the same prompt: one makes Claude explain the items, and the other makes it choose among them.